To inspect the model requests and tool uses inside an agent turn while reaching Claude through AWS, a developer needs a platform that lists tracing for Managed Agents. Amazon Bedrock does not list it, and neither does Amazon Bedrock (bedrock-runtime), although both support OpenTelemetry for the Messages API on all models. The remaining AWS option covers the Messages API on all models too and adds Managed Agents. Its name is Claude Platform on AWS.